Rafael Ortega maintains an open-source collection of add-ons for accountants on GitHub, where anyone can read it. Before his firm starts using it, he wants to know whether it would load properly, and he doesn't want the test to leave anything attached or saved.

What he needs is Validate Plugin Marketplace Repository in the Claude API. A plugin marketplace is where Plugins live, and this endpoint checks whether one held in a public GitHub repository would synchronize into claude.ai:

```
POST /v1/organizations/plugin_marketplaces/validate_repository
```

The check runs without connecting the marketplace or storing it, so passing it is not the same as having the marketplace set up. The repository must be a public GitHub one, which Rafael's is. For a marketplace uploaded as a `.zip` of its directory, the Claude API has a separate endpoint, `POST /v1/organizations/plugin_marketplaces/validate_archive`.